ZDR, short for zero data retention, is not available for Claude Managed Agents (beta) in general. The exception is self-hosted Managed Agents under Legacy ZDR, so both conditions apply together: the deployment is self-hosted and the arrangement is Legacy ZDR. Sessions in Managed Agents are stateful resources, and their transcripts persist until you delete them.